A sheet-music retailer moved Claude's link to its catalog database onto new signing credentials, hit trouble, and reversed the change on Tuesday. On Thursday an incident audit begins, and the engineer lists only the original credential, reasoning that the experiment is over.

The list may be one entry short. On a Claude Enterprise MCP tunnel, going back to the old certificate authority (CA) can leave a proxy still serving a certificate from the new CA, and that includes a proxy on an added host. Whenever that might be the case, the tunnel check adds the new CA's fingerprint to the list of expected CAs, in the step where an Owner helps.

The Owner then compares the full list with **Certificates** on the tunnel's page. Leaving the new CA off could get it revoked, and requests fail immediately on any install still using a revoked CA.